The publishing dialog box for a Linked billing app (Claude Platform OAuth, beta) opens when you click **Submit for review** on the app's page in the Claude Console. Save unsaved changes first, or the Console won't let you publish. Complete the steps that appear. Under **Prove your domain**, add the TXT record to your DNS, click **Check**, and click **Continue** when the domain reads **Proven**. Under **Include your connectors**, decide whether to include connectors. If a checkbox for the Linked Billing Terms (the Linked Billing Beta Terms) appears, select it. Finish by clicking **Submit for review** again.